A biotech company's IT developer wants to see which connectors (MCP servers) researchers use in the Claude Science desktop app. Filtering transcripts by tool name finds zero connector calls, although scientists use them daily.

Claude Science calls connectors from code run through its `repl` tool. In transcripts from the Claude Compliance API's local session messages endpoint (Claude Enterprise organizations), no block is named after a connector. A call sits in the code inside a `repl` `tool_use` block's `input`, for example:

```
host.mcp("<server>", "<tool>", ...)
```

Connector output shows up in the matching `tool_result` only where that code printed it.

To monitor use, parse the `input` string and match on the code it contains. Also pass `tool_use_input_max_bytes=-1` for these sessions. Long code is then returned up to the server maximum of about 1 MiB, instead of being cut at the 10,000-byte default before the connector call appears.